Printing an agent's answer to a terminal and then stopping at the right moment requires handling three cases on a Claude Managed Agents (beta) stream. Response text has to be pulled from text blocks, an idle session has to end the read, and an error has to end it too. In the Python SDK, those cases are the types `agent.message`, `session.status_idle` and `session.error`, checked while iterating over an open `stream`:

```python
for event in stream:
    if event.type == "agent.message":
        for block in event.content:
            if block.type == "text":
                print(block.text, end="")
    elif event.type in ("session.status_idle", "session.error"):
        break
```